**Q: We have hundreds of charge codes. How do I load them into Claude and stop people typing their own?**

When an Owner creates a project tag in Claude Enterprise, the Allowed values setting controls this. "Predefined values only" makes users choose from your list, while "Any value" lets them enter their own. You want the first.

Under Values, enter one value per line, or add a CSV file with a single column whose header is `value`:

```csv
value
CC-1042
```

For codes that arrive later, open the tag on the Tags page and click "Add values" or "Import CSV." Everyone in your organization can see tag values, so leave sensitive information out.